# Two ends of the range: Claude models that always think and models that wait to be asked

Very hard tasks are where thinking can help Claude, yet the Claude Messages API doesn't treat thinking uniformly across models. The current mechanism is adaptive thinking, requested with `thinking: {"type": "adaptive"}`, under which Claude determines when to think and how much. The two extremes of the lineup relate to this setting in opposite ways.

At one end, adaptive thinking is permanent and a request can't turn it off. This group contains every model in the following table.

| Family | Always-on models |
| --- | --- |
| Fable | Claude Fable 5.2 (`claude-fable-5-2`), 5.1 (`claude-fable-5-1`), 5 (`claude-fable-5`) |
| Mythos | Claude Mythos 5.2 (`claude-mythos-5-2`), 5.1 (`claude-mythos-5-1`), 5 (`claude-mythos-5`) |
| Opus | Claude Opus 5.6 (`claude-opus-5-6`), 5.5 (`claude-opus-5-5`) |
| Sonnet | Claude Sonnet 5.6 (`claude-sonnet-5-6`) |

At the other end are models that think only when the request sets `thinking`. For Claude Opus 4.8 (`claude-opus-4-8`) and Claude Opus 4.7 (`claude-opus-4-7`), the setting must be adaptive, as they support no other kind of thinking.

Three older off-by-default models have the reverse restriction and support only manual extended thinking, the legacy mode written `thinking: {"type": "enabled", "budget_tokens": N}`. They are Claude Haiku 4.5 (`claude-haiku-4-5-20251001`), Claude Opus 4.5 (`claude-opus-4-5-20251101`) and Claude Sonnet 4.5. Availability limits apply to two of them: Claude Opus 4.5 is deprecated on Anthropic-operated platforms, and Claude Sonnet 4.5 is retired everywhere except Amazon Bedrock (`bedrock-runtime`).

Consider one hard planning prompt sent with no `thinking` parameter. Claude Opus 5.6 applies adaptive thinking to it, while Claude Opus 4.8 and Claude Haiku 4.5 answer without thinking, and each of those two needs a different `type` to start.